Reviewing a junior colleague's build file, a team lead notices that only one header folder is listed. The colleague says compilation fails on files that are supposed to sit in a subfolder of supporting headers.

The Zoom plugin's "Common Build Errors" guide for the Zoom Video SDK for Linux has an entry for this: "helpers/zoom_video_sdk_*.h: No such file". Its solution is to include both paths in CMake's `include_directories`:

```cmake
include_directories(
    ${CMAKE_SOURCE_DIR}/include
    ${CMAKE_SOURCE_DIR}/include/zoom_video_sdk  # For helpers/ relative includes
)
```

The comment gives the reason for the second line: `${CMAKE_SOURCE_DIR}/include/zoom_video_sdk` is there for the `helpers/` relative includes, so `${CMAKE_SOURCE_DIR}/include` needs that companion. The lead can ask for the missing path to be added. The Zoom plugin is a partner-built Claude plugin in Anthropic's knowledge-work-plugins repository.